**Zoom divisions: how do I create one, see who's in it and assign it?**

The Zoom Users API has seven division operations, according to the Zoom plugin's reference in Anthropic's knowledge-work-plugins repository. Divisions are listed with GET and created with POST at `/divisions`. A single division is read, updated and deleted with GET, PATCH and DELETE on `/divisions/{divisionId}`. Membership has one path with two methods, shown with their operation IDs:

```
GET   /divisions/{divisionId}/users   listDivisionMembers
POST  /divisions/{divisionId}/users   assigndivisionMember
```

GET lists the division's members, and POST assigns a division. The path ends in `users`, not `members`, and the capitalization of the two IDs differs: `assigndivisionMember` has a lowercase "d".